**What should I review in the way my Android app reacts to Zoom Meeting SDK events and state changes?**

Three things, according to the Meeting SDK Android preflight runbook in the partner-built Zoom plugin for Claude (anthropics/knowledge-work-plugins). First, correlate meeting or session state changes with the participant's identity and role. Second, handle reconnect and waiting-room transitions explicitly. Third, keep callback, promise and event handlers idempotent, meaning that running a handler again has no additional effect. The runbook's stated reason for idempotent handlers is to avoid duplicate actions.